Tool runner (SDK) refers to an abstraction for applications that give Claude tools through the Claude API. It handles three jobs automatically. It runs the agentic loop, the repeated exchange of tool calls from Claude and tool results from the application. It wraps errors. It also provides type safety. A developer who uses it does not have to write those parts of tool use manually.